The MCP Tasks and Events Working Group, a Model Context Protocol group, lists three GitHub repositories among its resources. `modelcontextprotocol/ext-tasks` is the repository for the Tasks extension, and `modelcontextprotocol/ext-events` is the one for the Events extension. The third, `modelcontextprotocol/experimental-ext-triggers-events`, serves as the group's incubation repository.